This pipeline reads the outcome of a test tool call through a Claude Enterprise MCP tunnel running on Docker Compose:

```bash
docker compose logs --since 2m mcp-proxy | grep "request completed"
```

The first part prints recent output from `mcp-proxy`, the tunnel stack's proxy, and `grep` keeps only the lines containing `request completed`. Since `--since 2m` covers only the last 2 minutes, run it within 2 minutes of the moment a member asked Claude to use the connector's tool.